**Messages API status for adaptive thinking on three platforms**

The Messages API carries the status "Available" for adaptive thinking on Claude Models on Google Cloud (Google managed), Microsoft Foundry (hosted on Anthropic), and Microsoft Foundry (hosted on Azure). Adaptive thinking lets Claude decide for each request whether to reason and for how long. Managed Agents is not listed for the feature on any of these three platforms. The supported models vary, with 17 on the first two and 7 under Azure hosting.